**Design note: how the Voyage and Pinecone clients divide the work**

In the Claude Cookbook's February 2024 Python notebook on retrieval-augmented generation (RAG, where Claude answers from retrieved records), two non-Anthropic clients handle everything that happens before Claude is called.

The Voyage AI client converts text into embeddings, which are vectors representing meaning. It is built with `voyageai.Client`, and its `embed` method takes a list of strings, a model name and an input type. Vectors come back in order in the `embeddings` attribute, so `result.embeddings[0]` belongs to the first string.

The Pinecone client manages the index that stores those vectors. Where the index is deployed is described separately by a `ServerlessSpec`, here AWS in `us-west-2`.

```python
import voyageai
from pinecone import Pinecone, ServerlessSpec

vo = voyageai.Client(api_key=VOYAGE_API_KEY)
pc = Pinecone(api_key=PINECONE_API_KEY)
spec = ServerlessSpec(cloud="aws", region="us-west-2")

result = vo.embed(["Sample text 1", "Sample text 2"], model="voyage-2", input_type="document")
```

At retrieval time both clients are used in sequence. Voyage embeds the natural language question, and the populated index, opened earlier as `index = pc.Index(index_name)`, is queried with that vector to return semantically similar product descriptions.

```python
question_embed = vo.embed([USER_QUESTION], model="voyage-2", input_type="query")
results = index.query(vector=question_embed.embeddings, top_k=5, include_metadata=True)
```

Stored texts are embedded with `input_type="document"` and the question with `input_type="query"`, both on `voyage-2`. Each vector was upserted along with an ID of the form `f"description_{idx}"` and the metadata `{"description": description}`, so a match such as `description_1771` carries the readable product text in its metadata.